**Q: What actually happens in the live walkthrough part of the Virtual Claude Workshop?**

That segment is called "Day in the Life." It is presented live and follows one business leader using Claude through a single continuous morning. Anthropic frames it as a real workday, "not a demo sandbox." Four scenarios make up the morning: a brief pulled from Slack and Salesforce, a variance analysis that the CFO needed by noon, a board deck that, in Anthropic's words, "built itself," and an internal tool that Engineering said it couldn't get to this quarter. The segment is one part of the 1.5-hour workshop, which Anthropic presents with Tenex.